The break-trace skill in Anthropic's GL Reconciler plugin (repository `anthropics/financial-services`) lays out a trace path of three steps for a reconciliation break between the general ledger (GL) and a subledger. Step one pulls the GL side of the break. Step two pulls the subledger side. Step three diffs the attributes of the two records, lining them up to see where they disagree.